# Recipe: one Python call and one usage logger for a compacting chat

This recipe sends a request to Claude Opus 5.6 with threshold compaction (beta), which summarizes older context at a token trigger, and records what the request consumed.

```python
client = anthropic.Anthropic()
messages = [{"role": "user", "content": "Plan my garden layout"}]
response = client.beta.messages.create(
    betas=["compact-2026-01-12"],
    model="claude-opus-5-6",
    max_tokens=16000,
    system=[
        {
            "type": "text",
            "text": "You are a gardening advisor...",
            "cache_control": {"type": "ephemeral"},
        }
    ],
    messages=messages,
    context_management={"edits": [{"type": "compact_20260112"}]},
)
```

The `cache_control` marker on the system text caches that prompt apart from the conversation. The same `{"type": "ephemeral"}` value can also go on a `compaction` block in an `assistant` message, where it caches the summary.

The logger takes the response's `usage` object as parsed JSON:

```python
def summarize_usage(usage):
    steps = usage["iterations"]
    return {
        "total_input": sum(s["input_tokens"] for s in steps),
        "total_output": sum(s["output_tokens"] for s in steps),
        "context_input": steps[-1]["input_tokens"],
        "context_output": steps[-1]["output_tokens"],
    }
```

No existence check is needed on `iterations`. With the beta on, all responses include it, one entry per sampling iteration, each holding `type`, `input_tokens` and `output_tokens`.

The totals add all entries because the top-level token fields omit compaction iterations. Given a `compaction` entry of 180,000 input and 3,500 output tokens and a `message` entry of 23,000 and 1,000, the function returns 203,000 and 4,500, while the top level shows 23,000 and 1,000.

The context figures come from the last entry. When compaction occurs, the `message` iteration follows the `compaction` iteration, and the final counts reflect the effective context size afterward.